Re-running the commit, checking wallet configuration, and contacting support when the error is opaque are the three options a user should be offered after Tres Finance fails to trigger on-chain data collection. Before offering them, Claude is told to display the `message` field word for word. The signal for this failure path is `status == false` in the response of the `triggerCommit` mutation. Claude Code users get this handling from `tres-data-collection-commit`, one of the skills in the TRES Finance plugin.